"My great-grandmother was born in Cork," a user tells a family-tree helper. One question later, Claude asks where she came from. The app's code sends only the newest line each time, assuming the server remembers the rest.

The Claude Messages API is stateless by default: nothing from earlier requests carries over. Unless the app uses message threads, a beta feature in which the API keeps the conversation, every request's `messages` list must contain the full history. With the Python SDK and Claude Opus 5.6, the second request looks like this:

```python
import anthropic

message = anthropic.Anthropic().messages.create(
    model="claude-opus-5-6",
    max_tokens=1024,
    messages=[
        {"role": "user", "content": "My great-grandmother was born in Cork."},
        {"role": "assistant", "content": "Do you know roughly when?"},
        {"role": "user", "content": "Around 1890. Which records should I look for?"},
    ],
)
```

The app stores each turn and includes it in all later requests.